**How the Claude API names Plugin owners and actors**

A Plugin under an organization may belong to the organization or to a member. In the Claude API's Plugins resource, the strings `"organization"` and `"user"` are the two values of `PluginOwnerType`. The same split shows up in the types `PluginOwnerOrganization` and `PluginOwnerUser`, which together form the union `PluginOwner`. A separate pair, `PluginUserActor` and `PluginAPIActor`, describes actors, and the union of those two is named `PluginActor`.